Furiwake ("sorting") is the first agent to run in the Nakama, the fleet that Shahboz Ibragimov of Anthropic's Japan team operates on Claude Managed Agents. As he described it in October 2026, it reads the daily inbound queue and routes each lead to the right rep, balancing the number of leads and their priority and checking who is in that day. Every lead therefore has an owner before the team's day starts. After each run, Furiwake posts a report to a dedicated Slack channel showing every lead in and every lead assigned.